**Buying accuracy for a recycling depot's weigh tickets**

A recycling depot has Claude Opus 4.6 key weigh tickets into a desktop ledger. The manager asks for the most careful setting available, whatever it costs, and the developer is about to raise `effort` to `max`.

On this model that change isn't advised. Claude Opus 4.6 supports computer use, the screenshot, mouse and keyboard tool, only through the `computer_20251124` version, which requires a beta header. Anthropic's internal benchmarking for that tool says to avoid `max` on Claude Opus 4.6 and Claude Sonnet 4.6, because it adds token cost without improving accuracy on UI tasks. The suggested default for both is `medium`.

For reliability, prompting is another lever. The developer can tell Claude to take a screenshot after each step and evaluate whether the right outcome was achieved before moving on.